**Anatomy of a financial model built by Claude**

Investment analysis involves gathering data from research platforms, building a model and formatting it to firm standards, and this work can occupy analysts for days. Claude changes the analyst's role. It reads from connected data sources, applies the deal parameters it is given and generates a working Excel model. The analyst's task becomes reviewing assumptions and editing a spreadsheet whose formulas are live.

Claude Academy's worked example, a growth equity investment in a healthcare SaaS company, shows the result. Claude matched the workbook to the firm's investment committee (IC) template and produced five sheets:

| Sheet | Contents |
|---|---|
| Executive Summary | Deal parameters, returns for three scenarios, thesis and risk overview |
| Financial Model | 5-year projections |
| Scenario Analysis | Three scenarios and a sensitivity table for internal rate of return (IRR) |
| Risk Assessment | Risks with likelihood, impact and mitigation approach |
| Comps & Valuation | Public comparable companies set against the deal |

All formulas in that workbook were functional, and its colors followed private equity standards. Inputs were blue, calculations were black, and references to other sheets were green. A reviewer looking for the assumptions can therefore go to the blue cells.

Review continues inside the spreadsheet. After downloading the file and opening it in Excel, the analyst can use Claude for Excel, which is available on all paid plans. It gives an instant explanation of any formula, tests scenarios without breaking dependencies between cells, and traces an error back to where it began. Claude supplies cell-level citations for every calculation.